**Q: If Claude writes my overdue-invoice reminders, are they going to read like a robot wrote them? My customers know how I talk.**

The invoice-chase skill in Anthropic's Small Business plugin, kept in the GitHub repository anthropics/knowledge-work-plugins, has an instruction aimed at that worry. It tells Claude to read the plugin's shared voice profile before drafting any payment reminder. The voice profile is the reference that decides how a message sounds. The skill's reason is short: "Reminders go out under the owner's name." Your customers receive the message as coming from you, so reading the profile is a step that comes ahead of the drafting.